**The API call in the workflow playback example**

`client.beta.messages.create` is the method that sends a recorded workflow to the model in Anthropic's May 13, 2026 article "Best practices for computer and browser use with Claude". The example uses `claude-sonnet-4-6` with `max_tokens=4096`, the beta `computer-use-2025-11-24`, and a `computer_20251124` tool named `computer` with a 1280 by 720 display. Here `content` holds the user's prompt, the playback context and the recorded screenshots.

```python
response = client.beta.messages.create(
    model="claude-sonnet-4-6",
    max_tokens=4096,
    betas=["computer-use-2025-11-24"],
    messages=[{"role": "user", "content": content}],
    tools=[{
        "type": "computer_20251124",
        "name": "computer",
        "display_width_px": 1280,
        "display_height_px": 720,
    }],
)
```